**Three Skills That Deal With Conversions: A Comparison**

Conversions appear in several skills of Microsoft Ads Skills by PaidSync.ai, a Claude marketplace plugin for Microsoft Advertising (Bing Ads). Three of them approach the topic with different scopes, as the plugin's listing describes them.

| Skill | Job | What it covers |
|---|---|---|
| `microsoft-uet-conversion-check` | Checks conversion tracking | Whether the UET tag is installed and recording; each conversion goal's type, tracking status, count type, window and revenue setting |
| `microsoft-ads-audit` | Audits an account end to end | Conversion tracking first, then campaign structure, bid strategy against conversion volume, budgets and lost impression share |
| `microsoft-results-recap` | Writes a plain-words recap for a week or month | Spend, clicks, conversions, cost per conversion and revenue, against target and against the period before |

For `microsoft-uet-conversion-check`, tracking is the entire subject. The skill asks whether the UET tag is in place and recording, and it goes through the settings of the conversion goals one goal at a time.

In `microsoft-ads-audit`, tracking is the opening step of a wider review. After it, the audit turns to how campaigns are structured, how the bid strategy compares with the volume of conversions, and what the budgets and lost impression share show.

The third skill, `microsoft-results-recap`, treats conversions as a result to report. It places them beside spend, clicks, cost per conversion and revenue, and it gives two points of reference for those figures: the target and the previous period.